`OfMCPOAuth` is the variant of the `Auth` union that describes an OAuth credential for an MCP server when Go code adds it to a Claude Managed Agents vault. On create it points to `anthropic.BetaManagedAgentsMCPOAuthCreateParams`. The beta method `client.Beta.Vaults.Credentials.New` takes the vault ID followed by params holding `Auth` and a `DisplayName` wrapped in `anthropic.String`. The example stores a credential for Slack's MCP server, with `createParams` built beforehand.

```go
// createParams is an anthropic.BetaManagedAgentsMCPOAuthCreateParams
// whose MCPServerURL is "https://mcp.slack.com/mcp"
credential, err := client.Beta.Vaults.Credentials.New(ctx, vault.ID, anthropic.BetaVaultCredentialNewParams{
    DisplayName: anthropic.String("Alice's Slack"),
    Auth: anthropic.BetaVaultCredentialNewParamsAuthUnion{
        OfMCPOAuth: &createParams,
    },
})
```